**Q: How does the ip-legal plugin decide how big a redline should be, and when will it rewrite a full clause?**

The `/ip-clause-review` skill in Anthropic's claude-for-legal repository sets an order of preference, aiming for the smallest edit that achieves the playbook position:

- A word before a phrase: "twelve (12)" becomes "twenty-four (24)".
- A phrase before a sentence: "paid by the Buyer" becomes "paid and payable by the Buyer".
- Restructure a subclause before replacing the sentence, for example adding "(a)" and "(b)" to split a compound condition.
- A sentence before the clause.

A whole clause is replaced only when the counterparty's version is so far off that surgical edits would be harder to read than a fresh draft. The transmittal should then say so.